**How do I stop one person's cloud scheduled tasks from firing? They're already blocked by IP.**

In a Claude Enterprise organization, the IP allowlist (beta) won't do it, because a blocked user's cloud scheduled tasks keep starting runs with no time limit. You have two ways to end new runs for that one user:

- Remove the user from the organization.
- Take away any custom roles that grant the user the scheduled tasks permission.

The second option lets the person stay a member. If more than one custom role gives them that permission, take away each of those roles.